Three months into learning to program after years of driving a delivery van, a man wanted to send his first fix to a public project but worried that beginners would be mocked. He had picked anthropics/claude-code-action, Anthropic's repository for Claude Code Action.

The pledge that opens the repository's Code of Conduct covers him, since level of experience is on its list. Members, contributors and leaders pledge to make participation a harassment-free experience for everyone, regardless of age, body size, visible or invisible disability, ethnicity, sex characteristics, gender identity and expression, level of experience, education, socio-economic status, nationality, personal appearance, race, religion, or sexual identity and orientation. They make a second pledge too: to act and interact in ways that contribute to "an open, welcoming, diverse, inclusive, and healthy community."